## Why responses or prompts appear at the collector unselected

Model responses can reach an organization's OpenTelemetry collector from Claude Code in the terminal although the administrator never chose responses, because choosing prompts brings responses along. Prompts, responses, and tool content can likewise arrive inside raw API bodies, which are complete requests and responses. Apart from those overlaps, Claude Code exports no prompts, responses, tool details, tool content, or raw API bodies unless they're picked. The place to review those picks is **Content capture** in the Enterprise Admin Console.